**Telling commentary apart from the regulator's own word**

Outlets such as LawSites, JD Supra, Covington, Lexology, FPF, Artificial Lawyer, Hogan Lovells and IAPP write about what regulators do, but they are not the regulators. To keep that visible, Claude is told to label anything pulled from them with both the feed's name and `[secondary source]`. If the item reports a regulator's action, a "Trace to primary" note follows, giving a link to the regulator's site if known and otherwise 'find on <regulator>.gov before relying'. This handling is set out in `reg-feed-watcher`, a skill in the regulatory-legal plugin of Anthropic's claude-for-legal repository.